**Product by Product: What Quantium Said About Claude Code, Claude Cowork and Claude Models on Cloud Platforms**

Quantium is an AI and data analytics company that both uses Claude internally and deploys it for large enterprise clients. Justin Spratt, its Executive, AI Partnerships, discussed three parts of that work in a Q&A with Anthropic.

**Claude Code** had 600 users among Quantium's Claude Enterprise users, Spratt said. They included data scientists, engineers, consultants and members of back office teams.

**Claude Cowork** lets Claude work with local files and finish tasks autonomously for non-technical knowledge work. Spratt's own uses were research summaries, automated data flows and an inbox pass that flagged items he was missing. On the client side, he said, "The demand for Cowork is enormous. Every CIO and CISO we talk to is asking about it."

**The obstacle these two share** at enterprise scale is governance, in Spratt's view. His example was a listed enterprise, which can't deploy Claude Code and let an engineer use it against production data without identity mapping and access controls in place. He said pilots often start at smaller organizations because they face fewer constraints.

**Claude models for agents** were being deployed by Quantium through hyperscalers, the large cloud providers. The firm had moved to building agents natively on platforms like Amazon Bedrock and Google Agent Platform, selecting Claude models from a model garden, which is a platform's catalogue of available models. Spratt said part of the reasoning was pragmatic, and he gave two grounds. Enterprises default to the cloud they already use, and the hyperscalers were putting real funding into making agent workloads easy to spin up on their infrastructure.